**An agent that waits overnight for sign-off**

Before ordering materials, a home-renovation estimator pauses for the contractor's approval, which often arrives the next morning. The agent then sends "approved" with the last response `id` and gets a 404.

This is expected with message threads, the Claude API beta (header `message-threads-2026-08-12`) that holds a Messages API conversation on the server for a short time. A thread is deleted no more than 1 hour after its last use. A 404 with `error_code` `thread_not_found` means that the API can't continue the thread.

The recovery is a replay. Send the full conversation, including the approval message, together with `system` and `tools`, in a new create request:

```json
"thread": {"type": "create"}
```

Later turns continue from the new response's `id`. The estimator has to keep its own copy of the conversation for this to work.